Fetching the content or the metadata of a project's text document fails with a 404 in the Claude Compliance API when the document was deleted or its ID does not exist. Project files fall outside this error; it concerns only text documents, whose IDs look like `claude_proj_doc_...`. The message sent by those two endpoints is `No project document found with the provided id.`